**Q: A consultancy pitching us keeps mentioning its Claude-certified staff. Doesn't that just mean they sat through some courses?**

A: No, not according to Anthropic, which says a Claude certification represents validated capability rather than course attendance. Every exam in the Claude Certification Program is proctored, meaning taken under supervision, and identity-verified. Subject matter experts, including Anthropic's own Applied AI team, designed each exam to reflect real work done in the field. Anthropic also maps each credential to a specific role, from everyday practical use to building with the Claude API to architecting large-scale enterprise deployments, so that a buyer knows what a certified person was tested on.